About 150 MB is downloaded once when setting up Anthropic's computer-use-best-practices quickstart in anthropics/claude-quickstarts. The standard command is `python -m playwright install chromium`. People who prefer the faster uv route run these two commands, and can afterwards put `uv run` in front of any `python` command rather than activating the venv:

```bash
uv sync
uv run playwright install chromium
```

Either way, the download is a headless Chromium, and it is there for the quickstart's `browser` tool.